**How debugging can leave a project partly tagged**

Picture three tags for one project, rejected together by the Claude Admin API with an `error_code` that names none of them. You split them into three requests; two are accepted and one fails. The failing tag is now known, but the two accepted requests were real changes, so the project carries two of the three tags. Plan for that partial state in the project tags beta whenever you hunt for the culprit by submitting each tag separately.